# Stages of adopting subagent automation in Claude Code

Anthropic's subagents guide of April 7, 2026 advises "start conversational, automate later." Claude Code often spawns subagents (isolated Claude instances with their own context windows) by itself, but the guide holds that deliberate delegation produces better results than leaving it to chance. A team following that advice might move through these stages.

**Early: conversation.** Developers ask for subagents in plain prompts and watch which requests keep coming back.

**Early: CLAUDE.md.** The guide also counts this always-loaded file as a sound starting point. It suits rules such as sending every code review to a read-only subagent or running a research pass before every architecture question, and it fits teams that need the same behavior across members and sessions.

**As workflows repeat: skills.** A complex multi-step workflow is defined once in `.claude/skills/` and run with `/skill-name`, or loaded by Claude when a task matches its description. Skills fit actions that run regularly, operations that several team members need, and tasks a team wants standardized. In the guide's example, `/deep-review` launches a three-part subagent analysis, and Claude can also pick it up unprompted because its description mentions reviewing staged changes before commits.

**As workflows mature: hooks.** Hooks, which execute automatically at points in Claude Code's lifecycle, are the most automated approach. The guide's Stop hook runs `.claude/hooks/check-tests.sh` when Claude ends a turn. Failing tests produce JSON with `decision: "block"` and a `reason`, which Claude Code feeds back so that Claude keeps working. A `stop_hook_active` check lets Claude exit if a previous block already extended the turn, avoiding an endless loop.